**Should the remaining key presses run after a bad click?**

They should not. Say Claude Opus 5.5, using the computer use toolset `computer_toolset_20260801` on the Claude API, returns `left_click`, `key` and `screenshot` together, and the click fails. The key press was planned for a screen on which the click had worked, so running it would act on a state Claude didn't expect. Report the click as an error, leave the other two unexecuted, and still return a `tool_result` for each of them. In-order execution, stopping at the first failure, and answering every block are the handling rules for a batch action.